**Q: My Claude prompt cache keeps missing and I swear the prompts are identical. How do I find out why without diffing giant payloads by eye?**

Use cache diagnostics on Claude Platform, which is built to explain cache misses. Prompt caching works by reusing a cached prompt prefix, the opening portion of a recent request. Cache diagnostics compares a request with your previous one and reports where that prefix changed. The reported location tells you which part of the prompt to examine, and from there you can trace the code that builds it. Two prompts that look identical at a glance may still differ somewhere, and the comparison points to the spot.